**Q: Reviewing a teammate's change plan for our live Claude Enterprise MCP tunnel on Helm. It edits the egress policy for the forward proxy, applies it, and runs `doctor` at the end. Is that order OK?**

Move `doctor` to the front. It's the tunnel client's command that shows how the client connects to Anthropic, and each pod has to be shown using the forward proxy before this change removes the direct route. A client still connecting directly loses its connection when that route closes.

With the check passed, the plan should read:

1. In `values.yaml`, give `networkPolicy.egress.anthropic` the forward proxy's IP ranges and port.
2. Remove the forward proxy's temporary entry, and nothing else, from `networkPolicy.egress.mcpServers`.
3. Apply the change to the running tunnel stack.

These steps are for a stack whose forward proxy was added under `mcpServers`.